**Side by side: the data residency and speed dimensions**

Two dimensions of the Claude usage report follow the same pattern and are easiest to learn together. Both belong to `/v1/organizations/usage_report/messages` in the legacy Usage and Cost API, available to Claude Console organizations with Admin API credentials. New integrations are directed to the Usage and Cost Analytics API (beta).

| | Data residency | Speed |
| --- | --- | --- |
| Question answered | How was traffic routed geographically? | How much ran in standard versus fast mode? |
| Grouping value | `inference_geo` | `speed` |
| Filter parameter | `inference_geos[]` | `speeds[]` |
| Accepted filter values | `global`, `us`, `not_available` | `standard`, `fast` |

In both columns the grouping value is singular and the filter takes an "s" plus square brackets. Brackets mark the other five filters too: `models[]`, `service_tiers[]`, `context_window[]`, `api_key_ids[]`, and `workspace_ids[]`.

Pairing either dimension with `model` gives a per-model comparison:

```text
group_by[]=inference_geo&group_by[]=model
group_by[]=speed&group_by[]=model
```

Swapping the first half for a filter keeps one slice, either a single geo or fast mode alone:

```text
inference_geos[]=us&group_by[]=model
speeds[]=fast&group_by[]=model
```

Data residency has a third value because of model age. Models that came out before February 2026, those earlier than Claude Opus 4.6 and Claude Sonnet 4.6, lack support for the `inference_geo` request parameter. Their usage is reported under `"not_available"`. To see only those models, send `inference_geos[]=not_available`. Someone verifying geographic routing across an organization that still uses older models should expect this value in the grouped report.